Whether hostnames matter for an error in a `limited` cloud sandbox depends on the kind of error. If the 403 names a host that was blocked, look at what the Claude Managed Agents environment (beta, header `managed-agents-2026-04-01`) permits. If the 400 or 403 carries one of the Claude API's sandbox-restriction messages, no added hostname will help, as the API is what rejects the call. The setting that holds the permitted hostnames is `allowed_hosts`; Java and PHP code writes it `allowedHosts`, while C# and Go code writes `AllowedHosts`.